**Q: In the privacy-legal plugin's onboarding, the data subject request questions are just background for a company profile, right? They don't change what the plugin does?**

They do change it. Part 3 of the cold-start interview in Anthropic's privacy-legal plugin (claude-for-legal repository) asks about data subject access requests (DSARs): the volume ("one a month or a hundred?"), who handles them (you, or a support team with a runbook), and which systems a DSAR touches, meaning how many places user data lives.

These answers feed the `/dsar-response` skill. The systems list drives the locate step. The handler determines who gets the runbook. The SLA, or service level agreement, drives the deadline calculations.